**Decision guide for admins: matching Claude Team seats to usage**

An admin on Anthropic's Claude Team plan chooses between two seat types, standard and premium, and can buy more capacity beyond them. The questions below follow the plan as Anthropic described it on January 28, 2026.

**Is the goal more usage than Claude Pro provides?** Either seat type meets that goal. Anthropic states that every Team seat includes more usage than the Pro plan, so this holds for standard seats as well as premium ones.

**Is a standard seat's usage too small?** A premium seat is the larger option. It includes five times the usage of a standard seat on the Team plan. The multiple of five compares premium with standard, not with Pro.

**Do power users need still more?** Seats are not the only source of usage. If power users need even more than their seats include, an admin can purchase additional capacity for the team.

**How is the team administered?** The Team plan provides centralized admin controls and centralized billing. Anthropic says these make it easy to manage a team.

**Will the team's content be used to train Claude?** According to Anthropic, Team plan data stays private, and by default the company does not train Claude on Team customers' content.

In order, the usage options run from a standard seat, to a premium seat with five times as much usage, to additional capacity that an admin purchases.